**Q: Our agent sends `computer_20250124` with its requests. What happens when we point it at Claude Haiku 5.5, and what should we send in its place?**

The request fails: on Claude Haiku 5.5, `computer_20250124` returns a 400 error. Anthropic lists this as one of the ways that code written for Claude Haiku 4.5 can break. The replacement depends on where you call the model:

- On the Claude API and Google Cloud, use `computer_toolset_20260801`.
- On Amazon Bedrock, use `computer_20251124`.

An agent that runs on both the Claude API and Amazon Bedrock, for example, needs to pick the identifier according to the platform that each request goes to.